**JSON logs from the Claude apps gateway**

Some log collectors take an entry's level from a field. To serve them, the Claude Code 2.1.319 release let the Claude apps gateway write its operational log lines as JSON, each carrying `severity`, `time` and `message`. A gateway switches to this format when `CLAUDE_GATEWAY_LOG_FORMAT=json` is set.